An operations analyst at a logistics firm on a Claude Enterprise plan has written a warehouse handover guide in Claude Docs. She wants her shift leads to have it, and she also wants to send it to an outside consultant, but she can't invite the consultant by email address.

On Team and Enterprise plans, a Claude Docs doc can be shared with specific people, with a group, or with everyone in the organization. For the shift leads, she opens the doc, clicks "Share," and invites them individually or as a group.

The consultant is a different case. Sharing outside the organization works on Team and Enterprise plans only when an Owner allows it, and on Enterprise plans email invitations are off by default. She needs to ask an Owner of her organization to allow outside sharing before she can bring the consultant in.